On Monday a project manager worked with Claude on a status report in Word. On Thursday she wants to continue, and she has been keeping notes on paper in case the discussion is gone. She has also saved a duplicate of the report under a new name for next month.

Claude for Word handles both files. When she opens the Claude pane in a document where she used it before, it reopens her most recent conversation in that document and shows a notice saying so. If she prefers a clean start, she selects New chat.

The duplicate behaves differently. In a copy of the document, or in the same document under another name or folder, the pane offers that conversation instead of reopening it. She selects Continue to bring it back. Chat history lives locally in the browser and is not synced across devices, so this depends on using the same device.